An engineering lead at an insurance company hears from colleagues that letting AI touch software that ships to customers is unusual. She wants to check whether that holds. In the survey that Anthropic and the research firm Material conducted for the 2026 State of AI Agents Report, coding led adoption. Of the organizations represented by the over 500 technical leaders surveyed, nearly 90% used AI to assist with development, and 86% deployed AI agents for production code. The two figures measure different things: the first covers AI help with development generally, and the second covers agents working on code meant for production. Anthropic published both on December 9, 2025, in "How enterprises are building AI agents in 2026."